**Two conditions on the `region` field**

`region`, sent inside `provider_config` when registering an Amazon S3 bucket through the Admin API, has two conditions for customer-owned storage in Enterprise Frontier Safeguards (beta). The value must be among the regions that Anthropic supports, and it must be the AWS region that the bucket is in, for example `us-east-1`. Getting the second condition wrong has a specific result: activating the bucket fails.